A mobile developer's app talks to a Model Context Protocol (MCP) server over Streamable HTTP, and users on trains keep losing their connection mid-response. Her code remembered the last event it saw and reconnected to pick up where it stopped. On MCP specification revision 2026-07-28, that recovery no longer works.

Revision 2026-07-28 removed SSE (server-sent events) stream resumability and message redelivery from the Streamable HTTP transport, including the `Last-Event-ID` header and SSE event IDs (SEP-2575). When a response stream breaks, the in-flight request is lost, and the server does not replay missed messages. To retry, the client sends a new request with a new request ID; reusing the old ID is not the retry path. She deletes the code that tracks event IDs and sends `Last-Event-ID`, and makes her retry logic issue a fresh request with a newly generated ID.